How much could one fix be worth? The developer of a complaint-triage tool for a meal-delivery company, built on the Claude API, sees that cold-food complaints get routed to billing and hopes a repair will add ten points of accuracy.

Eval hill-climbing, the loop of improving an app against a fixed eval, offers a ceiling before any round is spent: a fix can gain at most what the cases showing the behavior currently lose. Count those cases, then total what the behavior costs the metric across them. Suppose 3 of 50 pass/fail train cases fail this way. Each is worth 2 points, so a perfect fix gains 6 points on that split, short of ten. That bound is then compared with the noise floor, the eval's chance variation. An effect smaller than the floor would be kept or reverted largely by chance.